**Clearing an attestation: cost summary**

Clearing an attestation on the Security posture page in claude.ai carries three costs:

- **The comment is deleted.** This includes a comment that you cannot see, and it cannot be undone.
- **The attestation ends**, if it is still in effect.
- **Attesting again may be unavailable.** After a clear, the page does not always offer a way to attest on that control.